Switching an application from one current version of Claude's code execution tool (the sandbox for Bash commands and files) to another does not change the documented format of the result blocks that come back. Whether a request names `code_execution_20250825`, `code_execution_20260120` or `code_execution_20260521`, the Claude API returns the same documented response blocks. The move itself is made by editing the tool's `type` value in the request:

```diff
- "type": "code_execution_20250825"
+ "type": "code_execution_20260521"
```